# Sessions and topics in the Zoom Video SDK

Four concepts organize the Zoom Video SDK, as the Zoom plugin's `build-zoom-video-sdk-app` skill (anthropics/knowledge-work-plugins) presents it. A **Session** is a video session, which is not the same thing as a meeting. A **Topic** is the identifier of a session and can be any string the developer chooses. A **Signature** is a JWT used for authorization. A **MediaStream** controls the audio and video streams.

The first two concepts are closely tied, because the topic serves as the session ID. Every participant who calls `client.join(topic, signature, userName)` with the same `topic` string ends up in the same session.

```javascript
await client.join('my-custom-session-123', signature, 'User Name');
await client.join('my-custom-session-123', signature, 'Another User');
```

Sessions are created just-in-time and not in advance. Until somebody joins, the session does not exist, and the first participant's join is what creates it. In the code above, the call made for `'User Name'` brings the session into being, and the call made for `'Another User'` enters that same session. No numeric meeting ID of the kind used in Zoom Meetings is involved.

The Zoom Meeting SDK follows a different model. A meeting must first be created through the API, participants join an existing meeting ID that came from the API, and meetings can be scheduled. The Video SDK needs no pre-creation, starts a session when the first participant joins with a developer-defined topic, and has no scheduling, since its sessions are ad-hoc.